Capturing raw meeting audio with the Zoom Meeting SDK for Linux involves two rules in the Zoom plugin's Linux transcription bot guide, one about memory and one about order. For memory, raw data should use heap mode, which the guide's example selects while initializing the SDK:

```cpp
init_params.rawdataOpts.audioRawDataMemoryMode = ZoomSDKRawDataMemoryModeHeap;
```

For order, the audio subscription comes second, and the call that has to precede it is `StartRawRecording()`.